A construction company's developer built a scanner for documents uploaded to Claude. It understands files only and returns an error for anything else. After an outage the scanner came back healthy, but scanning never resumed, and the logs showed an unfamiliar request being rejected roughly once a minute.

The scanner acts as the AI security server for Inference hooks, a Claude Enterprise feature, here using file checks (beta). When sustained failures trip the circuit breaker, Anthropic tests for recovery by sending a background request, and only a valid allow or deny verdict resets the breaker. That test request is a prompt, not a file.

A server that handles only files must therefore answer prompt requests too. Returning a valid verdict for the prompt lets automatic recovery succeed, provided no Inference hooks setting has changed since the trip.